**`page` and `next_page` on List Federation Issuers**

`page` is an optional string query parameter of the Claude API's List Federation Issuers endpoint (`GET /v1/organizations/federation_issuers`), and `next_page` is its counterpart in the response. Both hold an opaque cursor, meaning a value that you pass back as received. Sending a previous response's `next_page` value as `page` fetches the following page of federation issuers. A `next_page` of null signals that no more results remain.

```
GET /v1/organizations/federation_issuers?page=<next_page value from the previous response>
```